**I heard RileyBot came out of an actual school and not a big software vendor. Is that right?**

Yes. RileyBot was built by Sphinx AI, the subsidiary EdTech (education technology) company of Caterham School in the UK. Its architect is Adam Webster, who is the school's Director of Digital Transformation. Sphinx AI designed the platform specifically for K-12 environments: it adapts to students' ages and learning needs while maintaining strict safety standards, and it gives teachers and parents complete visibility into AI interactions. Anthropic's case study on RileyBot, which runs on Claude, says the work drew on Webster's experience as an educator and digital safety expert.